While porting a customer-status badge from Python to Java, a developer at a language-learning company needs to know what "no status" looks like in each SDK and what causes it.

The badge shows the customer's Enterprise Frontier Safeguards (EFS) status, a field on the user profile in Claude Platform. It is `programs.efs`, or `Programs.Efs` in the C# and Go SDKs. Its empty value is `null`, which each language writes its own way:

- Python and Rust: `None`
- Ruby: `nil`
- Java: `Optional.empty()`

The old code checked for `None`, so the port checks for `Optional.empty()`. The field is empty when the organization isn't set up for programs, or when the customer isn't marked as eligible. An empty value doesn't say whether Anthropic declined the user profile, so the badge shouldn't display it as a decline.